**Monitoring SSH hosts that fail Claude Desktop's sandbox or policy checks**

An admin who wants to watch for SSH hosts where Claude Desktop found a problem with the sandbox or with the organization's policy can do so from an OpenTelemetry collector. Filtering on `service.name` equal to `claude-desktop` is the way to locate the events for those failed checks. Two conditions in Claude Desktop's configuration have to hold for anything to show up: `otlpDesktopLogLevel` must not be `off`, and `otlpEndpoint` must be set.